An e-ink kitchen display for a meal-prep service redraws the full paragraph on every refresh, so a lone text fragment is useless to it. The Python server has to send everything the agent has written so far each time more arrives.

With Claude Managed Agents (beta, header `managed-agents-2026-04-01`), a stream opened with `event_deltas=["agent.message"]` delivers fragments as `event_delta` events. The SDK helper `accumulate_managed_agents_event` folds each into the prior snapshot, held in a `previews` dictionary keyed by event ID:

```python
match event.type:
    case "event_delta":
        preview = accumulate_managed_agents_event(
            previews.get(event.event_id), event
        )
        if preview is not None:
            previews[event.event_id] = preview
            text = "".join(block.text for block in preview.content)
            print(text)
```

The lookup key on a delta is `event.event_id`. Writing the result back lets the next delta build on it. The running text can stop short if the server sheds deltas under load, so the buffered `agent.message` supplies the final paragraph.